**The window opens, but nothing will start**

A paralegal at a small firm tells the office's IT contractor that her new Claude app looks fine. It opens without any error, yet every chat she begins and every task she hands over fails to start.

Her firm runs Claude Desktop on third-party (3P). When that app opens normally but chats, tasks, and Code sessions fail to start, the contractor has two things to check.

The first is a failed download. The app fetches its VM workspace bundle and the Claude CLI binary, which is the agent helper, from `downloads.claude.ai` whenever the device lacks the versions it needs. Messages such as **Couldn't download Claude's workspace** or **Couldn't download Claude Code** point to this cause.

The second is the endpoint security software on her device. Security software can, among other things, lock or quarantine the downloaded files.